**Evaluating agents whose right answers expire**

News digests, tracking of raises and monitoring jobs work on fresh data each time, which means yesterday's correct result soon stops being correct. The grading rubric therefore has to serve as the evaluation. A comparison point is still kept for the next agent version: the first output verified that day is stored when the build closes, purely as a regression baseline. The launch-your-agent skill for Claude Managed Agents names that file `evals/case-01/expected.md`.